# Questions from Claude Enterprise administrators, late 2026

**Can our own system decide whether an uploaded file is accepted?**
For some files, yes. File checks for Inference hooks entered beta for Claude Enterprise organizations on December 4, 2026. With them, your AI security server can allow or deny some of the files that members upload on claude.ai, and the decision comes before storage.

**Can a script change what a Claude Tag Access bundle contains?**
The Claude Tag API can read and replace two parts of an Access bundle: its GitHub repositories and its plugins. These endpoints are in beta for Claude Enterprise organizations, and calls use the `experimental-claude-tag-2026-10-21` beta header.

**Why did web search numbers go up in our usage report?**
The List User Activity endpoint of the Claude Enterprise Analytics API had been undercounting. Its top-level `web_search_count` missed some search tools that Claude uses in chats, and a fix now includes those searches, most of them from Chat and Cowork unified. Data for November 17, 2026 (UTC) onward is affected, including days you already downloaded. Earlier days keep their old counts, so a step up around that date may come from the fix.

**Why does a connector count that was `null` now hold a number?**
A separate fix covers the Get Connector Usage endpoint of the same API. The session counting change, a new rule for when a chat counts as a session, reached chats gradually. In those chats, `individual_auth_distinct_user_count` and `managed_auth_distinct_user_count` skipped users who had used a connector. For most organizations both fields now include most of them, so values can be higher or no longer `null`. The fix starts with data for November 19, 2026 (UTC) and leaves earlier days as they were.